**More than one lookup in a single reply**

A travel planner built on the Claude API has tools for flights, hotels and weather. Its loop was written to expect one tool call per response, and it drops the rest when a response asks for all three lookups.

This is parallel tool use: Claude can make several tool calls in one response. The developer has two ways forward. The first is to rewrite the loop so that it handles every call and returns the tool results according to the result-formatting rules, which keep parallel calls working. The second is to disable parallel calls, an option if the planner must take one step at a time.

The execution semantics, the formatting rules and the way to disable the behavior are all described at `https://platform.claude.com/docs/en/agents-and-tools/tool-use/parallel-tool-use.md`.